**Getting an MCP App listed on Claude's Artifacts page**

To have Claude list a remote connector's MCP App on the Artifacts page, the developer edits the metadata of one tool on the MCP server. The tool's `_meta` needs two things side by side. One is `ui.resourceUri`, which must stay in place. The other is an entry of type `global` inside an `entrypoints` list, held under the `openai/ui` key. A tool with both is a global entry point, and its `_meta` in the `tools/list` result reads:

```json
"_meta": {
  "ui": { "resourceUri": "ui://example/home" },
  "openai/ui": { "entrypoints": [{ "type": "global" }] }
}
```